**Any full sample apps for Claude Managed Agents with a chat UI? Snippets aren't enough.**

Anthropic provides three complete, runnable applications that each pair Claude Managed Agents (beta) with a popular chat framework. All are in the `anthropics/claude-quickstarts` repository on GitHub:

| Framework | Directory | App |
| --- | --- | --- |
| Vercel's Chat SDK | `managed-agents/chat-sdk` | Research analyst |
| assistant-ui | `managed-agents/assistant-ui` | Spreadsheet analyst |
| CopilotKit (AG-UI) | `managed-agents/copilot-kit-ag-ui` | Personal finance assistant |

In every one, the framework draws the chat while a managed session, meaning a running agent instance, carries out the agent loop on the server side.